**Q: Is there a shortlist of Claude API speed tricks that always pay off, so I can skip testing those?**

No technique gets that pass in `/claude-api latency-optimize`, the claude-api skill's latency workflow. Caching, streaming and limits are all held to the same standard as any other change, because every workload differs.

Two pieces of evidence are required before a change is called a win, and both must come from your own workload:

1. The project's eval (its check on answer quality) shows that quality held.
2. A measurement shows that the wait fell.

Either one alone is not enough. A change that is quicker but unchecked for quality hasn't earned the label, and neither has one that preserved quality but was never timed.